Installing the Python packages for the Accounting Email Listener, part of the email-agent demo in the anthropics/claude-agent-sdk-demos repository, can be done by hand in three steps. Run `python3 -m venv venv` to create a virtual environment, `source venv/bin/activate` to activate it, and `pip install -r requirements.txt` to install the dependencies. The scripted route replaces those steps: mark the setup script executable and run it, using the file named `setup_listener.sh`.

```bash
chmod +x setup_listener.sh
./setup_listener.sh
```